More than 500,000 hours saved in total was the figure Anthropic gave for one organization in its January 21, 2026 article on agentic coding trends. According to that article, the organization's teams shipped engineering code 30% faster while also creating over 13,000 custom AI solutions. The company behind those numbers was TELUS, one of the examples in "Eight trends defining how software gets built in 2026."